"Delete stored reflections" is the last item on the Reflect page in Claude, where users on Free, Pro, Max, and Ultra plans view their monthly recap of how they've used Claude. Selecting it and then "Delete" removes the stored recaps of the current account, for all periods and on all devices, and can't be undone. Recaps you deleted aren't included in your Claude data export. In some cases a recap can stay stored for longer after deletion.